After a self-hosted Claude Code runner pool is deleted, the Compliance API activity feed (`GET /v1/compliance/activities`) shows which pool it was. The pool's ID is given in `runner_pool_id`, and the display name the pool had when it was deleted can appear in the optional `display_name` field. The activity that reports this deletion has the type `claude_code_runner_pool_deleted`.